**How to fix sign-in to the mail server for risk detection emails**

A self-hosted Managed Agents server takes its mail credentials for risk detection emails from two places. The user name is the `mail.username` setting, and the password is the `CMA_MAIL__PASSWORD` environment variable. Work through these steps when the server log or the `check-mail` command reports a sign-in problem.

1. **Supply both halves of the credential, or neither.** If you see `mail.username is set and the mail password is not`, define `CMA_MAIL__PASSWORD`, or take `mail.username` out. The reverse case reads `the CMA_MAIL__PASSWORD environment variable is set and mail.username is not`. For that one, add `mail.username`, or delete the variable.

2. **Check which sign-in forms the mail server allows.** The message `the server offers no sign-in form this sender can use` calls for a change on the mail server itself. Enable `PLAIN` or `LOGIN` sign-in there.

3. **Correct rejected credentials.** When the message is `the server answered 535`, look again at `mail.username` and at the password, and fix the one that is wrong.

4. **Write email addresses in bare form.** The error `must be one plain email address` points to the way an address is written. Use the shape `local@domain`. For example, write `alerts@example.com`, and leave off a display name such as "Risk Alerts".

5. **Restart the Managed Agents server.** Every fix for a settings error ends with a restart.